Only pull requests from the same repository, and events that are not pull requests at all, trigger the cloud sign-in step in a Claude Security scan on Amazon Bedrock or Microsoft Foundry. A pull request whose head is in a different repository skips it. The rule comes from this line on the AWS and Azure sign-in steps in the Claude Security plugin's sample GitHub Actions workflows:

```yaml
        if: github.event.pull_request.head.repo.full_name == github.repository || !github.event.pull_request
```